What's Needed is one of the headings in the escalation brief template of the customer-escalation skill, part of Anthropic's customer-support plugin. It calls for a specific ask, such as investigating the root cause, prioritizing a fix, making a product decision or approving an exception, plus a deadline for resolution or an update:

```
### What's Needed
- [Specific ask — "investigate root cause", "prioritize fix",
  "make product decision on X", "approve exception for Y"]
- **Deadline:** [When this needs resolution or an update]
```